An operations lead at a manufacturer has a settings hook that calls an MCP tool, plus a skill that staff must approve before use. He asks whether an employee's plugin could disable the hook by refusing its call, or load the skill without asking anyone.

Claude Code's sec-default mod covers both at `tool.check`, the permission event. The call of a settings `mcp_tool` hook that is, or may be, the organization's (told by `next.origin.hookOwner`) goes past the user tier, where plugins a person installs sit. It does so in the mod's `.catch` too, because a refused hook is skipped.

The skill is also protected: a person's plugin does not load by itself a skill that the organization has a person approve.